Controlling the cost of an MCP tool that calls a third-party API starts with not paying twice for the same query; rate limits come second, as a safety net. Storing upstream responses makes repeated queries free and absorbs thundering-herd bursts. The mechanism that `abuse-protection.md` recommends is an in-process LRU cache whose key is the normalized query, with no secrets in that key and entries that last for hours. The file is a reference of `build-mcp-app` in Anthropic's `mcp-server-dev` plugin.